**One install for eight web apps**

A frontend contractor counts eight web apps in the examples of Anthropic's anthropics/commerce-agents repository and dreads installing each separately. He also wants to know where the common chat code sits.

The apps form one npm workspace, defined in `examples/package.json`. It covers `web-shared` plus every `*/storefront-web` and `*/merchant-web`, so a single command installs all of them:

```bash
(cd examples && npm ci)
```

The common code is `web-shared/`, the npm package that all eight apps import. It contains the API client, the session and turn hooks, the event types, the transcript and inspector components, shared primitives and icons, and two app frames, `storefront/` and `portal/`. Its `protocol.ts` mirrors the Python file `commerce_common/streaming.py`, so he can read the two side by side to see the event types on each end.